Months of running data sit in Apple Health on Grace's iPhone, and she has been copying weekly totals into a spreadsheet to see whether her half-marathon training is working. The health features in the Claude iOS app do this analysis directly. With her permission, Claude reads and analyzes Apple Health data to help her understand fitness patterns, track progress toward goals and see trends in native charts.

Grace qualifies because she is in the US and on a Pro plan. Health features are in beta, limited to Pro, Max and Ultra plans, and currently available only to users in the US. Access is read-only: Claude cannot write or modify entries in Apple Health, so it can't add a run she forgot to log. Claude is not a medical device and cannot provide medical guidance; she should always consult a licensed professional.